# How to handle the messages you meet when moving cloud work to your terminal

Claude Code lets you continue a cloud session in your terminal. Four kinds of message can come up along the way.

1. **Push before the environment expires.** A cloud session runs in an environment that can expire, and unpushed work and files can disappear with it. Claude Code warns with `Work in this session that isn’t pushed can be lost soon` or `Files in this session can be lost soon`. Push what you want to keep when you see the first warning.

2. **Leave out `--fork-session`.** That flag cannot fork a cloud session. Using it ends in `--fork-session can't fork a cloud session, so nothing was opened or sent`.

3. **Check your local git state if teleport complains.** Teleport, run as `/teleport`, has requirements for the local checkout. Problems with the git stash surface as:
   - `Nothing was stashed: this checkout has a MERGE_AUTOSTASH record`
   - `Nothing was stashed: refs/stash is set, but git lists no stash entries`
   - `the stash list holds something /teleport did not put there`

   The message `Branch '<branch>' was not checked out` belongs to the same set of teleport requirements.

4. **Expect a possibly shorter history.** Compaction replaces earlier messages with a summary. A cloud session continued in the terminal may be loaded from its most recent compaction, and then the summarized messages are not present. Claude Code announces this with `Loaded from the session's last compaction, so the messages it summarized aren't here.` If an early exchange seems to be missing, look for this notice first.